An engineering manager at a logistics startup has a problem: her developers produce features quickly with AI coding assistants, but pull requests pile up waiting for someone to check them. A colleague mentions a review tool, and she wants to know what it is and who built it before booking a demo.

The tool is cubic, an AI-powered code review platform. According to Anthropic's customer case study, cubic was founded by former Instagram and Meta engineers and uses Claude to help engineering teams ship high-quality code faster. Its two founders are Allis Yao and Paul Sanglé-Ferrière. Yao previously led engineering teams at Instagram and Meta. The pair noticed that code review was becoming the new bottleneck: developers could generate features at unprecedented speed, and reviewing that code couldn't keep pace.